**Our team has used Claude in Slack all month, yet the Claude Tag usage page shows $0.00. Is tracking broken?**

Probably not. Check whether a promotional credit is covering your usage. The Claude Tag usage page at `claude.ai/admin-settings/usage/claude-tag` leaves credit-covered usage out of its count, so that usage appears as $0.00.

The figure you want is on the analytics page. Open `claude.ai/analytics/claude-tag`, find the **Spend by channel** table, and read the **List price** column. It gives each channel's spend at list price for the current month, and it includes the usage that the promotional credit paid for.